A test engineer contributing to an official Model Context Protocol (MCP) SDK notices that the shared checks for protocol compliance never exercise one behavior. She wants to know who writes those tests and why the score matters to her SDK.

The MCP conformance test suite is owned by the Conformance Testing project at github.com/modelcontextprotocol/conformance. Authoring those tests is out of scope for the MCP SDK Working Group. The score matters because SDK tier assignments depend on conformance scores. The SDK Working Group consumes the results, and it works with the Conformance Testing project to ensure that every official SDK runs the suite and publishes its results. It also feeds gaps in test coverage back to that project. Her missing case is such a gap: the working group can pass it on, while the test itself belongs to Conformance Testing.